**Design note: a multilingual, always-on insurance quoting assistant on the Claude API**

*Goal.* The team wants a car insurance support chat that serves customers in many languages at any hour and can produce quotes.

*Availability.* Continuous human coverage can be costly and hard to staff. Claude offers support around the clock without tiring, and it copes with sudden jumps in query volume during peak periods without extra hiring or training.

*Languages.* One chatbot is enough. Because Claude can hold conversations in over 200 languages, the design includes no per-language bot and no extensive translation process.

*Conversation style.* Customers often send complex, open-ended questions. Claude handles a wide range of inquiries in natural, context-aware conversation, so the team will not script responses or program many variations of user phrasing. Claude will be instructed on the brand's tone and values so that it represents them consistently, where human agents might vary in style.

*Product knowledge.* Coverage answers depend on Claude having the needed information in its context. The team will assess whether that calls for retrieval-augmented generation (RAG).

*Quoting.* Quotes come from tool use, in which Claude requests a call to an external API. Claude first asks questions to establish eligibility and the right quote, adapting as the customer replies. Next it requests the quote generation API tool with the collected details. It then synthesizes the tool's response into a natural message that presents the quote.

*Environment.* The build runs on Python 3.10 or later, with a Claude API key set as `ANTHROPIC_API_KEY`, and these packages:

```bash
pip install anthropic streamlit python-dotenv
```